Under the tool-use contract of the Claude API, Claude behaves less like a text generator and more like a function that an application calls. The application specifies which operations are available and what shape their inputs and outputs take. Claude determines when and how to call them, and it does so by emitting a structured request. It never runs anything on its own: the application's code or Anthropic's servers carry out the operation, and the result flows back into the conversation.